**Q: How does marketing-monday know who my competitors are, and where does it look?**

Step 3 of the marketing-monday skill in Anthropic's Small Business plugin is a competitor scan that runs inline and needs no connector. It checks the owner's saved watchlist of competitors. The first time, it asks for three or four names and then saves them. For those competitors it scans public sources: their sites and pricing pages, social and ad activity, job postings, and any press. When HubSpot is connected, the scan also adds HubSpot win-loss notes to what it finds on the public web.